A game studio's tools engineer, Tomasz, is hand-writing a small Model Context Protocol (MCP) client. He needs to ask a server for something and get an answer back, and he wants to know exactly which fields that outgoing message must carry.

In the MCP 2026-07-28 schema, a message that expects a response is a `JSONRPCRequest`:

```ts
interface JSONRPCRequest {
  method: string;
  params?: { [key: string]: any };
  jsonrpc: "2.0";
  id: RequestId;
}
```

Three fields are required. `jsonrpc` is always the string `"2.0"`, `id` is a `RequestId`, and `method` is a string. The fourth field, `params`, is optional; when present, it is an object with string keys and values of any type. Tomasz fills in the three required fields on every such message and adds `params` only when he has arguments to send.